**`IBOData`: the Data role for Zoom breakout rooms**

`IBOData` is the interface of the Data role, one of five breakout room roles in the Zoom Windows Meeting SDK. Its listed capability is reading: it gives access to breakout room info, user assignments and names. The breakout rooms guide in the partner-built Zoom plugin, found in Anthropic's knowledge-work-plugins repository, includes Data in the typical role set of hosts, co-hosts and regular participants alike.